# How to poll a TRES Finance report until it finishes

These steps follow the tres-report-create skill in the TRES Finance plugin for Claude Code. They apply once an export has been triggered and its row is known to exist.

**1. Fetch the newest row with your name.** Pass the exact `exportName` from the trigger, sort newest first and take one result:

```graphql
query($name: String, $ordering: String, $limit: Int) {
  report(name: $name, ordering: $ordering, limit: $limit) {
    results { id name status link reportSize exportFormat createdAt }
  }
}
```

```json
{ "name": "<the exportName from Step 1>", "ordering": "-created_at", "limit": 1 }
```

The earlier existence check uses the same arguments but selects only `results { id name status }`.

**2. Spell the names as shown.** The skill warns that mistakes here fail silently. Sorting uses `ordering`, not `orderBy`. The download address, a presigned S3 URL, lives in `link`, not `downloadUrl`. The report type is in `exportFormat`, not `exportType`.

**3. Filter on `name` only.** Filtering by `exportFormat` finds nothing: triggers send the format in UPPER_CASE, but the stored value is lowercase, as in `rollup_breakdown`, so an exact match fails.

**4. Act on `status`.**
- `IN_PROGRESS`: pause about 60 seconds, for example with `sleep 60` in a shell, and query again.
- `DONE`: `link` now holds the presigned download URL.
- `ERROR`: the generator rejected the inputs, perhaps because a required filter was missing. Read the failure message, correct the parameters and trigger again. Do not silently repeat the identical call.

**5. Cap the loop.** Make at most 10 attempts, roughly 60 seconds apart.